Before the volunteers at a community theatre add any outside tool to Claude, their treasurer, Dev, likes to check whether the developer is a known party. One volunteer has proposed a plugin to improve how the theatre's site appears on Google, and Dev asks what can be learned about its maker.

The plugin is Website SEO Audit by Pagespool, and its page in the Claude marketplace shows a field called "Developer tier" with the value "Verified". The marketplace explains the label in these words: "Verified plugins come from developers whose identity Anthropic has verified." For Dev, this means Anthropic has verified the identity of Pagespool, the developer named on the listing. That sentence is a statement about who the developer is. A "Learn more" link beside the explanation on the listing points to further detail.